**Same memory store, same transcripts, but I swap the model on the dream. Does my price change?**

It can, because the rate follows the model. Claude Managed Agents bills a dream at the standard API token rates of whichever model you select for it. A dream created with `model="claude-opus-5-6"` is charged at Claude Opus 5.6 token rates, and one created with `model="claude-haiku-5-5"` is charged at Claude Haiku 5.5 token rates. Dreams are research preview jobs that turn a memory store and past sessions into a new, reorganized store. To compare two runs, read `usage` on each dream, which reports the exact totals. The number and length of the input sessions also affect cost, roughly linearly.